Priya runs a two-person travel startup and wants her teammate to try her new tools in Claude this afternoon. She has no server to host them on and does not want to enter payment details just for an experiment.

The `build-mcp-server` skill, part of Anthropic's mcp-server-dev plugin in the anthropics/claude-plugins-official repository, has a reference file for this case: deploying to Cloudflare Workers. The skill is the plugin's entry point for designing and building MCP servers that work with Claude. Its reference calls Cloudflare Workers the "Fastest path from zero to a live `https://` MCP URL." It gives three points in support: there is a free tier, no credit card is needed to start, and deploying takes two commands. For Priya, the result is a `workers.dev` address ending in `/mcp`, which her teammate pastes into Claude.